Farah manages a research team's tooling. After a brief slowdown in the service that screens their Claude activity, she wants to list which uploads went ahead unscreened. That service is an Inference hooks endpoint, and with a fail open configuration the Compliance API feed (`GET /v1/compliance/activities`) records such cases as `inference_hooks_request_failed_open` activities.

She keeps the entries whose `event` is `"file"`, which marks an uploaded file that went ahead without a verdict. It is the value that a call to the endpoint carries as `type` for a file. An absent `event` means the request's prompt or its tool calls, so the field does not tell those two apart. `request_id` is Anthropic's identifier for the uninspected request. When a call to the endpoint was made for that request, the call carried this value as `request_id`, which Farah can search for in her endpoint's logs.